Putting a Claude Files API file into `summary.csv` on the local disk means copying one stream into another. The response body is the stream being read, and a newly created `FileStream` is the one being written. Both streams are declared with `await using`, while the `HttpResponse` itself is declared with `using var`. This complete program targets Anthropic C# SDK 12.41.0 or later, with no beta header:

```csharp
using System.IO;
using Anthropic;

AnthropicClient client = new();

using var download = await client.Files.Download("file_011CNha8iCJcU1wXNR6q4V8w");
await using Stream body = await download.ReadAsStream();
await using FileStream target = File.Create("summary.csv");
await body.CopyToAsync(target);
```

The API calls involved are `client.Files.Download` and `ReadAsStream()`.